Positive control(s), scrambles, an unrelated folded protein and a decoy target make up the control set that accompanies a panel of binder designs. All of them pass through exactly the same protocol as the designs, their numbers are written out, and every positive is identified by name and provenance. The requirement appears under "Binding evidence beyond the objective" in the dossier template of binder-gauntlet, a skill in Anthropic's life-sciences GitHub repository.